**Q: We have five machines grouped together. Does the Claude for Manufacturing report calculate OEE for each machine or for the group, and what will it call the group?**

The daily-production-report skill tells Claude to compute OEE (availability × performance × quality) per asset or per line and to state which grain it used. It warns that an OEE averaged across a cell of five machines hides the one machine causing the problem, and finding that machine is usually the entire point of looking.

For naming, the skill has Claude follow your plant's vocabulary. If your people say cell, line or work center, the report should use that word, taken from the `## Plant context` block.